**Q: Curious about something: once Claude has written out its todos in a Claude Agent SDK session, can it look at them again, or can it only add and update items?**

It can read them back. In a session that has the Task tools, Claude uses `TaskList` to read the todo list and `TaskGet` to fetch one task's full details. They sit alongside `TaskCreate` and `TaskUpdate`, which add and change tasks.

From Claude Code v2.1.268, which the TypeScript Agent SDK bundles from v0.3.268, these tools are available by default only on Claude Opus 4.7, Claude Sonnet 4.6, Claude Haiku 4.5 and earlier models. On other models, opt in, for example by setting `CLAUDE_CODE_ENABLE_TODO_TOOLS=1` in the `env` option. If you set `CLAUDE_CODE_ENABLE_TASKS=0`, Claude Code provides `TodoWrite` instead of the four Task tools.